The `confirm` option of the Anthropic Python SDK's computer toolset (`computer_toolset_20260801`) takes a callback that approves or refuses each desktop action. It is mandatory in one case: the constructor of a `BetaAbstractComputerToolset20260801` subclass requires it while `type`, `key` or `hold_key` is enabled. When the option is left out, the SDK asks nothing before any call, and that includes clicks.

```py
# MyDesktop subclasses the beta class BetaAbstractComputerToolset20260801 and implements type
desktop = MyDesktop(backend, confirm=confirm)
```